The Apollo plugin for Claude comes with 3 pre-built skills: contact enrichment, ICP-driven prospecting (ICP meaning ideal customer profile) and one-shot sequence loading. These skills chain multiple Apollo APIs together into complete sales workflows. According to the plugin's listing in the Claude plugin marketplace, those workflows run with "no manual steps, no tab switching."